**The `status` values of an External Storage bucket**

`status.healthy` and `status.last_checked_at` describe a check that already happened. They come back from `GET /v1/organizations/external_storage/{external_storage_id}` in the Claude Admin API, where External Storage means a customer-owned storage bucket; the request needs `anthropic-beta: efs-2026-10-01`. The first field records whether the bucket passed the latest check that reached a result, and the second records when that check ran. The response is not a live test of the bucket.